Aggregated figures on how widely Claude has been adopted in an organization, and how engaged its users are, come from one interface. Programmatic access to activity logs, chats, files, and projects comes from another. In Claude Enterprise, Anthropic's offering for deploying Claude to employees, the first is called the Analytics API and the second is called the Compliance API.